**Q: I've been assuming that joining a session with the Zoom Video SDK for Windows just gives back an error code, like initializing does. Is that right?**

No. On the `IZoomVideoSDK` object, the SDK's singleton entry point, `joinSession(context)` joins the session and returns the session object itself, an `IZoomVideoSDKSession*`. The Windows API reference in the Zoom plugin of Anthropic's knowledge-work-plugins repository also lists `getSessionInfo()`, which returns the current session as the same type. Leaving is the call that returns an error code: `leaveSession(end)` leaves or ends the session and returns `ZoomVideoSDKErrors`.

```cpp
IZoomVideoSDKSession* joined = sdk->joinSession(context);
IZoomVideoSDKSession* session = sdk->getSessionInfo();
ZoomVideoSDKErrors err = sdk->leaveSession(end);
```